# Decision guide: Code Mode with cloud providers and gateways

Claude Code's Code Mode (experimental, off by default) has Claude write JavaScript that makes tool calls. Use these questions when a session reports `Code Mode (experimental) isn't available` for a connection reason, and start a new session after any change.

**1. Does the reason say `it only works directly with the Anthropic API` or `it only works with the Anthropic API`?**
If you use a cloud provider with no gateway, update Claude Code to v2.1.331 or later. If a gateway is involved, continue as though the reason were `it isn't offered yet through a gateway or proxy`.

**2. For the gateway reason, do you use an Enterprise Admin Console sign-in?**
If so, run `/status` and read `API provider`. A provider that Code Mode's requirements rule out, such as `Microsoft Foundry` or `Amazon Bedrock (Mantle)`, means you turn off Code Mode to stop seeing the line. With any other provider, or without that sign-in, go on to question 3.

**3. Can the gateway be removed?**
Keep it, and turn off Code Mode to hide the line, in any of these cases:

- Your administrator set up the gateway.
- You need the gateway.
- You use Claude for Government.

Otherwise, remove the gateway's settings and key and connect directly. `HTTPS_PROXY` can remain set.

**4. Did you sign in to a Claude apps gateway?**
Two more steps apply. Delete the gateway's entries from your user settings, and run `/logout`. That command also removes saved MCP server logins and plugin secrets.